An online shop's checkout team runs slow tests through Claude and wonders how their loop will know that Claude has nothing left to do for now. With async tools on the Messages API (Claude Opus 4.8 and newer), where a slow call is first answered with `status: "running"`, the signal is a call to the wait tool. It arrives as a normal `tool_use` block named `wait`, and text can precede it in the same assistant message:

```json
{ "role": "assistant", "content": [
  { "type": "text", "text": "The tests are running." },
  { "type": "tool_use", "id": "toolu_02", "name": "wait", "input": {} }
] }
```

The input in this example is empty. The application answers the call itself, leaving it unanswered until the tests finish, with no request open meanwhile. The tool is declared in `tools` as `{ "type": "wait_20261101", "name": "wait" }`.